In round two of tuning, a Claude-powered smart-home assistant started passing a case about dimming the lights. The developer would like to know what it did differently, but his logs keep only final answers.

Claude Platform's hill-climbing workflow (`/claude-api hillclimb`) keeps one trace file per rep (repeated run) of each case in every round: `traces/<id>_rep<k>.json`. It holds the verbatim conversation as a JSON list of turns, each with `role`, `content`, and optional `thinking` and `name`. The role is `system`, `user`, `assistant`, `tool_call` or `tool_result`.

```json
[{"role": "user", "content": "Dim the lights."},
 {"role": "tool_call", "name": "set_lights", "content": "..."},
 {"role": "tool_result", "content": "..."},
 {"role": "assistant", "content": "Done."}]
```

The analyzer, which reads traces between rounds, can diff `baseline/traces/case_17_rep0.json` against `v2/traces/case_17_rep0.json` and see exactly which behavior changed.